When a tmux user sees dimmed `alt` text in place of a Claude Code mod's picture, four basics are worth checking. Claude Code must be v2.1.310 or newer, and tmux must be 3.3 or newer. The outer terminal hosting tmux has to be Ghostty, kitty 0.28 or later, or iTerm2 3.5 or later. Claude Code has to be in a regular tmux pane, since a tmux popup doesn't qualify. These are among the conditions, together with the tmux options `focus-events` and `allow-passthrough`, under which the mod's `Image` element draws inside tmux.